Code that needs the ID of the User from a `UserRemoveResponse` object in Anthropic's organization Users API should read the `user_id` string. A second string field in that object always holds an identical value, so moving to `user_id` yields the same ID. That second field, which is marked as deprecated in favor of `user_id`, is `id`.